A grant writer has a deadline and needs to keep drafting in his word processor all afternoon. He also has a chore in another Mac app that involves a lot of clicking and filling in fields, and he would like Claude to handle it at the same time.

Background mode for computer use fits this case. In Background mode, Claude clicks, types, and opens apps on the user's Mac while the user keeps working in another window. The writer stays in his draft, and Claude works on the other app in the background. Anthropic announced the mode on September 2, 2026, as a beta for Pro and Max plans, available in Claude Cowork and Claude Code through the Claude Desktop app on macOS.